**Q: Everyone on my team suddenly has only the Default model in Claude Code. We do have a model list in our managed settings, so what gives?**

Your `availableModels` value is probably invalid. When that key is present in a managed source but can't be validated, Claude Code enforces it as an empty allowlist until it's fixed, which leaves only the Default model available. If the list is fine apart from an entry that isn't a string, Claude Code strips that entry and enforces the valid subset instead.

Look at the companion key `availableModelsMatch` as well: an invalid value there is treated as `exact` until corrected. Running `claude doctor` shows each invalid entry with its source and field.